**Is `medium` effort a good middle ground for Claude Fable 5.2 research work?**

I figured each effort step buys a similar quality bump, so I was going to settle on `medium`.

The steps were uneven for Claude Fable 5.2 in Anthropic's DeepResearch Bench II test, which was run on the Messages API before the model's release. Across the 44 research tasks every setting answered and the judge fully graded, the results were:

- `low`: 54.5%, $1.50 per task
- `medium`: 55.0%, $2.20 per task
- `high`: 57.7%, $4.86 per task

Moving from `low` to `medium` added 0.6 points (computed before rounding), and its 95% interval of -0.6 to 1.8 spans zero, so no measurable improvement came from it. Only `high` separated from `low`, by 3.3 points, and it cost 3.2 times as much.